A newly hired engineer inherits a property listing generator that runs on the Claude API. The handover notes say the previous owner "might have arranged" audit records of Anthropic staff viewing the company's prompts. Her query for such events comes back empty, and she cannot tell whether recording was ever set up.

The feature is Access Transparency, which logs human views of covered content by Anthropic personnel as `anthropic_access` events on the Compliance API Activity Feed. To find out whether it is enabled for an organization, the customer contacts their Anthropic account representative. The same contact handles a request to get it.

Access Transparency is available to eligible customers, and eligibility can be checked in the contract terms or with the representative. Her next step is a message asking whether the organization has it enabled and, if not, requesting it.